**Design note: choosing a subject key for Claude Compliance API activities**

Our event index stores entries from `GET /v1/compliance/activities`, the Claude Compliance API's activity feed. Each activity type names the thing it acted on in its own field, so the index needs a subject key per type. This note sets the keys for four types.

`platform_federation_rule_workspace_removed` needs a pair. The event means that a federation rule was disabled for one workspace, so we index `federation_rule_id` together with `workspace_id`, the tagged ID of that workspace.

`platform_file_content_downloaded` needs one key. It is logged when content is fetched through `GET /v1/files/{file_id}/content`, and `file_id` is the tagged ID of the downloaded file.

`platform_memory_created` reports a new agent memory document. We index `memory_id` ("mem_01HX...") as the subject and `memory_store_id` ("memstore_01HX...") as the store it belongs to. `memory_version_id` ("memver_01HX...") is the version that the change produced and connects the event to the version history. It is optional and nullable, so its column allows empty values.

`platform_google_managed_project_data_controls_updated` reports an update to a Google Cloud project's Google-managed data controls. The subject is `gcp_project_number`, the number of that project. The applied changes arrive in the optional `updates` array, and we store each as a child row. When a row's type is `cmek_external_key_id`, the region's customer-managed encryption key changed: `previous_value` is the old External Key's ID and `current_value` is the new one's.

```python
SUBJECT_KEYS = {
    "platform_federation_rule_workspace_removed": ("federation_rule_id", "workspace_id"),
    "platform_file_content_downloaded": ("file_id",),
    "platform_memory_created": ("memory_id", "memory_store_id"),
    "platform_google_managed_project_data_controls_updated": ("gcp_project_number",),
}
```